**Three classes in my project talk to Claude: a summarizer, a tagger and a chat helper. Each has its own `AnthropicClient` field. Any downside?**

Yes. In the Anthropic Java SDK, every client comes with a connection pool and thread pools of its own, so three clients mean three sets of pools. Sharing those pools between requests is more efficient, and an application should create only one client. Build it once and hand the same instance to all three classes:

```java
AnthropicClient client = AnthropicOkHttpClient.fromEnv();
```

If one class temporarily needs different settings, such as another base URL, `withOptions()` on the shared client gives it a modified configuration that runs on the same pools and leaves the original untouched.